A team inherits an eval for its Claude-powered app and wants to verify it. Five questions apply. Are the tasks well designed? Is the harness that runs them sound? Are the metrics clean? Is the grader well designed? Can the eval detect the change the team cares about? Those five areas form the eval health checklist. The same list guides a new eval, whose runner, grader and case set are built to meet each item, and it is applied again as a last check before the first full paid pass.